A plant manager asked only for fresh prices on a heat-treated pin. The search for vendors turns up just one company cleared to make it, and she wonders whether that detail deserves more than a footnote.

The `supplier-quote-request` skill in Anthropic's Claude for Manufacturing plugin says it does. Its Step 8 instruction reads: "If exactly one approved supplier exists, flag it loudly — that is the finding". The skill adds that this is usually more urgent than the package it appeared in. Once the candidate suppliers are identified, the buyer releases the request-for-quote package; that release is a gate held by a person. Steps 9 to 13 then follow, often across several conversations. They cover drafting one email per supplier for the buyer to send, tracking responses, reading the bids, comparing them in code, and recommending, with the buyer deciding.